The Google Drive connector is the optional one among the three tools suggested for building a clickable prototype in Claude Cowork, the others being Figma and GitHub. It does two things in that workflow: it reads the flow description, and it writes the link to the prototype back to the project doc. Like other Cowork connectors, it is set up under Customize → Connectors.